`mcp_servers` remains the home of an MCP connector server's connection details even when the server's tools arrive mid-conversation. The tools come in through a `tool_addition` block in an appended `role: "system"` message, with an `mcp_toolset` as its `definition`. Sending that form takes `mcp-client-2026-09-15` in addition to the `inline-tools-2026-09-15` beta header. The MCP header is available on the Claude API and on Claude Models on Google Cloud (Anthropic managed). It includes `mcp-client-2025-11-20` and is sent in place of that older header.